**The effort ladder and thinking on Claude Opus 5**

Effort was the primary way to steer Claude Opus 5 at its launch on July 24, 2026. The model supports all five levels: `low`, `medium`, `high`, `xhigh`, and `max`, the last intended for capability-critical work. The level also decides whether thinking may be switched off with this setting:

```
thinking: {"type": "disabled"}
```

It is accepted at `high` or below. Paired with `xhigh` or `max`, it returns a 400 error, which is a breaking change from Claude Opus 4.8.